A car-repair diagnostic chatbot on Claude Mythos 5.1 seems to forget its own reasoning after a few turns, and the developer wants a checklist ordered by cost. The Python probe for the Claude API's preserved-thinking check replays requests saved in `captures/`:

```text
python3 shared/preserved-thinking-migration/drop_block_probe.py captures/ --dry-run
python3 shared/preserved-thinking-migration/drop_block_probe.py captures/ --yes --count-tokens --mode error
python3 shared/preserved-thinking-migration/drop_block_probe.py captures/ --yes --json probe.json
python3 shared/preserved-thinking-migration/drop_block_probe.py captures/ --yes --mode error
```

Line one validates the capture and prints the plan without sending anything. Line two is a free pass on the token-counting endpoint, where each 400 marks a break. The last two are billed. Line three replays in `drop_block` mode, in which mismatched thinking blocks are removed, with one conversation per file. Line four sets `prefix_mismatch_behavior` to "error" and is worth running when he wants the text of the 400.